# Decision guide: Messages API or Managed Agents for remote MCP servers

Claude can reach remote Model Context Protocol (MCP) servers through the MCP connector in two products, the Messages API and Claude Managed Agents. The connector is in beta on every model, so model choice does not settle the question. Platform and credential handling do.

**Which platform are you on?** The Claude API, Claude Platform on AWS and Claude Models on Google Cloud (Anthropic managed) offer both routes, each in beta for all models. Microsoft Foundry lists the connector for the Messages API only, again in beta for all models, and has no Managed Agents listing for it.

**Where should the server be defined?** A Messages API caller supplies the configuration with each request: an `mcp_servers` array, plus a matching `mcp_toolset` object in `tools`. With Managed Agents, you declare the MCP servers on the agent.

**Who handles credentials?** For an OAuth server on the Messages API, your code gets the access token, refreshes it, and sends it as `authorization_token`. In Managed Agents, each session references a vault to supply credentials, which keeps secrets out of the agent definition.

| Situation | Route |
| --- | --- |
| Running on Microsoft Foundry | Messages API |
| You want server and tool settings in each request | Messages API |
| You want servers declared on an agent, with credentials per session | Managed Agents |

One data fact matters before choosing the Messages API route: `/v1/messages` requests with `mcp_servers` are eligible for neither zero data retention (ZDR) nor HIPAA, and their data is retained under Anthropic's standard policy.